In the Zoom plugin's cobrowse-sdk skill, the "JWT Authentication" guide names two roles in Zoom Cobrowse, customer and agent, and says each should get its own JWT (authentication token). The wording is "Generate different tokens for customer and agent roles." The plugin is a partner-built Claude plugin for planning, building and debugging Zoom integrations, published in Anthropic's knowledge-work-plugins GitHub repository.